**Q: Python SDK, Claude Managed Agents: how do I create a lead agent that delegates to two agents I already made?**

Put their IDs in `subagents.predefined_agents`. Here `client` is your SDK client, and `reviewer_agent` and `test_writer_agent` were created earlier:

```python
lead_agent = client.beta.agents.create(
    name="Engineering Lead",
    model="claude-opus-5-6",
    system="You coordinate engineering work. Delegate code review to the reviewer agent and test writing to the test agent.",
    tools=[
        {"type": "agent_toolset_20260401"},
    ],
    multiagent={
        "type": "multiagent_20261001",
        "subagents": {
            "type": "enabled",
            "predefined_agents": [
                {"type": "agent", "id": reviewer_agent.id},
                {"type": "agent", "id": test_writer_agent.id},
            ],
        },
    },
)
```

Listing these two doesn't confine the lead to them. It can still delegate to inline agents (unsaved ones it defines itself) and use dynamic workflows (programs running many agents in the background), because both stay on until you disable them. Managed Agents is in beta, and `multiagent_20261001` is unavailable on Amazon Bedrock.